# Project proposal: unblock the developer assistant during test runs

**Problem.** Our assistant, running `claude-opus-5` on Amazon Bedrock (bedrock-runtime), goes silent whenever it starts the test suite. With ordinary tool results, Claude can't answer a user's quick question or do anything else until the tests finish. Results from faster tools called alongside the suite are held back for just as long.

**Proposal.** Adopt async tools on the Messages API. The application answers the test call at once with a `tool_result` block carrying `status: "running"`, and sends the test output when the suite completes.

**Platform constraint.** The feature is stable on bedrock-runtime, but only through InvokeModel. Our integration uses Converse, which doesn't support it, so that code has to move. Async tools on bedrock-runtime are also unavailable in AWS GovCloud. The other platforms where the feature is stable are the Claude API, Amazon Bedrock, Claude Platform on AWS, Microsoft Foundry, and Claude Models on Google Cloud, both Anthropic managed and Google managed.

**Work we take on.** Our service will run the slow jobs, maintain the list of running calls, do the waiting, and send each result when it's ready. The alternative considered is async tools in Claude Managed Agents, in which Anthropic runs the tool loop for us.

**Risk.** Test logs can contain text from outside our control, which is one of the cases that calls for safe handling of async tool output. That care matters most when a tool takes a risky step, such as a deploy or a payment. Our assistant can deploy, so we will settle output handling before implementation begins.